# Post-mortem: a transcript archive job that missed its plan

**What happened.** A team planned to condense an archive of meeting transcripts with Claude Sonnet 5.6 through the Message Batches API. Three planning assumptions were checked afterward. Two were wrong and one was right.

**Wrong: 700,000 words fit in one request.** The planner reused a rule of about 750k words per 1M tokens. That ratio describes models from before the current tokenizer (the component that splits text into tokens), which was introduced with Claude Opus 4.7. Claude Sonnet 5.6 has a 1M-token context window, and on the current tokenizer that comes to roughly 555k words or 2.5M Unicode characters. A 700,000-word bundle has to be split.

**Wrong: each result could run to 300k tokens.** The plan relied on the beta header `output-300k-2026-03-24`, which allows up to 300k output tokens on the Message Batches API. The models named for it are Claude Opus 5.5, Opus 5, Opus 4.8, Opus 4.7, Opus 4.6, Claude Sonnet 5.5, Sonnet 5, Sonnet 4.6, and Claude Haiku 5.5. Claude Sonnet 5.6 is absent from that list. Its published max output is 128K tokens, a figure given for the synchronous Messages API.

**Right: batching halves the token price.** The Batch API takes 50% off both input and output. Against the base rates of $2 and $10 per million tokens (MTok), the job pays $1 and $5. For 30 MTok in and 4 MTok out, that is $30 + $20 = $50, compared with $60 + $40 = $100 at base price.

**Changes made.** Bundles are now sized against the 555k-word estimate, and the plan no longer counts on the 300k header for Claude Sonnet 5.6.